**Semantic tool search**

Semantic tool search is a way for a Claude application to find relevant tools by comparing the meaning of text rather than just matching keywords. The Claude Cookbook demonstrates it in Python in the recipe "Tool search with embeddings". The technique has a prerequisite: each tool definition must first be converted into an embedding vector, a list of numbers that captures the definition's semantic meaning. Searches then run against those vectors.